**What values do I need to handle for `cache_miss_reason.type`?**

*I'm writing a handler for Claude API cache diagnostics and want every branch covered.*

`cache_miss_reason` is a discriminated union, meaning its `type` field determines which variant you received. There are six types in two groups.

Four of them identify the first point where your request diverged from the previous one:

- `model_changed`
- `system_changed`
- `tools_changed`
- `messages_changed`

The remaining two mean that no comparison was produced:

- `previous_message_not_found`
- `unavailable`

A `*_changed` type names the part of the request to fix. The other two do not locate a divergence. Your handler should also allow for `diagnostics` being `null` and for `cache_miss_reason` itself being `null` before it reads `type`.